**Decision guide: how much the Common Room contact-research skill lets Claude say about a person**

The contact-research skill, part of the partner-built Common Room plugin in anthropics/knowledge-work-plugins, ties each part of a contact profile to the evidence available. These questions decide what goes in.

**Did website visit data come back?** If so, Website Visits reports the last 12 weeks as a total count of visits plus a list of the pages visited. If not, it is left out.

**Is Spark data non-null?** Spark is Common Room's research on a contact. Only with non-null data does the Spark Profile appear, giving the persona type, a background summary and influence signals.

**Is the record sparse?** The skill's example is a contact with nothing beyond name, title, email and tags, and with `sparkSummary` null. Claude is then told not to fill the template. It should show just what was returned, list what is missing, and add any web findings on the person's name and company.

**Are there real signals behind an inference?** According to the skill, conversation starters, persona inferences and engagement assessments all depend on real signals. Sparse data does not qualify, and neither do results from Prospector, the lookup used for people outside the user's workspace.

**If the signals are there, how does the profile close?** Account Context gives 1–2 sentences on the status of the contact's company, and Conversation Starters follows with 2–3 specific, signal-backed openers.

**Where is further guidance?** The file `references/contact-signals-guide.md` contains conversation starter principles, a guide to Spark personas and full descriptions of the fields.